**Q: Which claude-desktop-buddy files draw the GIFs and remember which pet I picked?**

GIF drawing is in `src/character.cpp`, which decodes and renders GIFs for the desk pet in Anthropic's claude-desktop-buddy firmware. GIFs are used when you load a custom character in place of an ASCII pet.

Your pet selection is handled in `src/stats.h`. That file holds four things backed by NVS, the storage that the firmware persists its data to: stats, settings, owner and species choice. A species is one of the eighteen ASCII pets, which the menu item "next pet" cycles through, and the choice persists to NVS.

```
src/
  character.cpp  — GIF decode + render
  stats.h        — NVS-backed stats, settings, owner, species choice
```